Aiko, a product designer, gives Claude Code a very tall screenshot of a dashboard and asks why a tooltip label is misaligned. Claude describes the layout but overlooks the tiny label.

Claude views pictures through Claude Code's Read tool, which returns PNG, JPEG, GIF, and WebP files as visual content that Claude can see. With a large screenshot, the version Claude sees may be downscaled, and fine detail can get lost. The fix is to ask Claude to crop the region that matters, for example with ImageMagick run through the Bash tool, and then read the cropped file. Aiko might say, "Crop the top-right corner around the tooltip and look at that crop."

File size has a hard ceiling too: Read refuses any image file larger than 128 MB.